Sixty-year-old Hana wants to try putting her family recipe site online, but she is tired of services that ask for payment details before she has seen anything work.

Ample Computer, the Claude marketplace plugin for website and app hosting that Claude runs, doesn't ask for them at the start. According to its listing, new accounts start on the free plan and no credit card is needed. There are two ways to sign in: with Google, or with a code sent to the user's email. Hana can pick whichever suits her. One limit is worth knowing in advance: the listing marks sending email from the app's own address, such as `hello@yourapp.ample.run`, as a feature for paid plans, so the free plan she starts on would not include it.